An operations engineer has three tool servers written by three teams, in Ruby, Python and JavaScript. His Ruby chatbot has the launch command hard-coded, and he edits it each time he switches servers.

The `connect_to_server` method in the Ruby Model Context Protocol (MCP) client tutorial removes that chore by choosing the command from the script's extension with `File.extname`:

```ruby
command = case File.extname(server_script_path)
when ".rb"
  "ruby"
when ".py"
  "python3"
when ".js"
  "node"
else
  raise ArgumentError, "Server script must be a .rb, .py, or .js file."
end
```

A `.rb` MCP server runs with `ruby`, a `.py` server with `python3` and a `.js` server with `node`. Only those three extensions are accepted. If the engineer passes a path with any other extension, the method raises an `ArgumentError` instead of launching a server.